"The all-in-one performance testing toolkit" is the phrase that one Claude marketplace listing uses to describe its plugin. The plugin in question is CodSpeed, and the "Made by" field on its page also reads CodSpeed. Anyone looking for this performance testing plugin can find its entry at claude.com/marketplace/plugins/codspeed.